Priya runs a small physiotherapy practice and is building a chat assistant on Claude through Amazon Bedrock. A patient types, "Remind me about my appointment a week from Thursday," and Priya wants a real reminder to come out of that message.

Prompting alone won't get her there, because Claude has three limitations with time-based tasks. It might know the current date but not the exact time. It doesn't always handle time-based addition well, especially when looking many days into the future. It also has no built-in way to set a reminder.

Tool use is the feature that fits. Priya writes custom tools, which are functions on her own server that Claude can ask to have run, and each one handles a specific gap. One reports the current date and time, one adds a duration to a date, and one sets the reminder.